**`low` effort and search calls on Claude Fable 5.1**

The `low` effort level changes how readily Claude Fable 5.1 uses search. Compared with Claude Fable 5, it is less likely at this setting to call a search or retrieval tool and more likely to respond from what it remembers. Effort can be changed mid-conversation, so in some cases the simplest fix is to raise it just for the turns that need a lookup instead of for the entire conversation. In other cases, a system prompt nudge toward verification helps.